**Agent Battle: do I need a full game run every time I tweak the config?**

No. The *Agent Battle* workshop in anthropics/cwc-workshops, a 45-minute competition in which you configure a Claude Managed Agent to drive a local game bot over MCP, includes a fast decision-probe loop run with `--eval`. It tests a configuration change in about 30 seconds, whereas a full run takes 5 minutes. If you edit the system prompt or swap the model, for instance, you can probe that change with `--eval` first and then decide whether to commit to the 5-minute run.